A developer forecasting costs for a recipe site's maintenance agent multiplies token counts by prices in a spreadsheet and treats the result as the total. On Claude Managed Agents, the list cost of a session has two components: tokens, priced with prompt caching, and session runtime. The spreadsheet needs a line for each.

The token line also depends on cache duration. Prompt caching lets repeated context be reused, and cache writes with the 1-hour duration cost more than 5-minute cache writes. The price of a cache read differs by model.

Anthropic priced its internal defect-search benchmark as tokens plus runtime, with stated exceptions. Five Claude Opus 5.5 runs at `high` effort ran partly with the 1-hour duration and were priced from token counts at 5-minute prices. In Claude Fable 5.2's solo runs, runtime was under 0.2% of a run's cost and was left out.